Cost per completed task, as opposed to cost per token, is the yardstick for deciding which Claude model is cheaper on the Claude API. It measures the spend needed to get a job finished, failures included. When a low-priced model fails, the tokens of the failed attempt are still billed, the retry is billed next, and the failure then costs whatever it costs downstream. A low per-token price leaves out the retry and the downstream cost, so it cannot identify the cheaper model alone.